**Do I have to configure every Slack channel explicitly for Claude Tag?**

*Q: I assumed a channel with no Claude Tag settings has no configuration at all, so my script was going to write every setting to every channel. Is that needed?*

A: No, a channel doesn't start blank. By default, a Slack channel inherits its Claude Tag settings, which control whether Claude is on and how it behaves, from two places: its workspace and your organization's Slack defaults. An organization owner sets those defaults in claude.ai. When a channel should follow the inherited value, leave that setting alone. With the Claude Tag API (beta, Claude Enterprise organizations only), send a setting to a channel only where that channel should differ from what it inherits.